A dashboard designer sorted the failures of her company's scheduled agents into two columns, one for shelved things and one for missing things. A reviewer asked whether any failure fits neither column.

Four do. In the Anthropic Terraform provider's `anthropic_beta_deployment` data source, `paused_reason.error.error` holds the failed run's error for a paused deployment, which is a configured instance of an agent. It has 14 variants. Five are "archived" errors and five are "not found" errors, which leaves `mcp_egress_blocked_error`, `organization_disabled_error`, `self_hosted_resources_unsupported_error` and `unknown_error`. A layout with only her two columns would have no place for these. She adds a third column for the four remaining names, so every documented variant under `paused_reason.error.error` has somewhere to appear on the dashboard.